**`retrieve()` and `workspaces.create()` under `client.beta.organization`**

`client.beta.organization.retrieve()` fetches information about the Anthropic organization. `client.beta.organization.workspaces.create(name="Production")` creates a workspace and returns an object whose `id` feeds later calls, such as adding a member. The spelling here is Python, and these Claude Admin API operations follow the same shape in each of the other SDK languages, with accessor names adapted; Go, for instance, reads organization info with `Organization.Get(ctx)`.

```python
org = client.beta.organization.retrieve()
ws = client.beta.organization.workspaces.create(name="Production")
print(ws.id)
```